Three kinds of data are at risk when a Go service decodes Claude API request JSON and encodes it again with the Anthropic Go SDK. An explicit null on a field that isn't a `param.Opt[T]` can be lost, as can a key unknown to the struct or an unrecognized variant of most unions, and nothing reports the loss. Serializing with `json.Marshal` in the first place is accurate. The limitation lies in deserialization, because the `Param` types, `MessageNewParams` and `ToolUnionParam` among them, were designed only for requests going out.